Darnell, a data center technician, has just seated a new BlueField-3 card in a server. It is the first day for this hardware, and he needs to get the platform software onto the card from the host machine.

The NVIDIA DOCA plugin in the Claude marketplace includes doca-bf3-deployment, a skill for BlueField-3 (BF3) day-1 platform bring-up. Its listing specifies the route it covers: the classic RShim/BFB path. BFB refers to a BlueField bundle, the package that gets pushed to the DPU, and RShim is the channel it travels over. On that path, the bundle is pushed to the DPU over RShim using bfb-install, run from the host. Darnell's situation matches on each point, because his device is a BF3, the job is day-1 bring-up, and he is working from the host side, where bfb-install is used.